# How to release a Claude Code mod to your team

These steps take a finished mod, which is a Claude Code plugin with a hooks module (Claude Code v2.1.287 or later), from your machine to your teammates. The example mod lives in a directory named `first-mod`.

1. **Run the automated tests.** Change into the mod's directory and run `claude plugin test` in your shell. The command works without opening a session, signing in or reaching the network.

2. **Read the results.** Each test gets a line with its name and outcome, such as `(pass) /tally reports the tool calls the mod has seen [22.87ms]`. Below those lines are the totals, for instance `1 pass` and `0 fail`, and a summary like `Ran 1 test across 1 file.` Differences in the timings are expected, since they vary from one run to the next.

3. **Validate the directory.** Run `claude plugin validate ./first-mod` from the parent directory and fix what it reports.

4. **Set the version.** A mod is versioned like any plugin, in its manifest.

5. **List the mod in your own marketplace.** A private repository that keeps one directory for each plugin works for a team.

6. **Register the marketplace where the team works.** Adding the marketplace to a repository's settings makes it available to everyone who works in that repository.

7. **Tell teammates how to get it.** They install the mod with the `/plugin` commands in Claude Code, and they use the same commands to update it when you publish a later version.